# How to register and activate External Storage with the Claude API

External Storage, in the Claude API's beta Organization endpoints, is a bucket in an organization's own cloud account that has been registered with the organization. Bringing one into use takes a create call followed by an activate call.

**Step 1: Register the bucket.** Call Create External Storage.

```
POST /v1/organizations/external_storage
```

The new storage is saved with the status `pending_configuration`. Verification comes later, at activation.

**Step 2: Find the storage.** To see what the organization has registered, list its External Storage. Results are ordered newest first. A single storage can be fetched by its ID.

```
GET /v1/organizations/external_storage
GET /v1/organizations/external_storage/{external_storage_id}
```

**Step 3: Activate it.** Activate External Storage verifies pending storage and makes it available.

```
POST /v1/organizations/external_storage/{external_storage_id}/activate
```

The check applies to pending storage. When the storage is already available, active or draining, the call returns it unchanged and performs no check, so repeating the call on such storage does not verify it again.

**Step 4: Rename it when needed.** Update External Storage changes the storage's name or clears it.

```
POST /v1/organizations/external_storage/{external_storage_id}
```

Renaming does not depend on the earlier steps being finished, because the update call works in any status. A bucket still in `pending_configuration` can be renamed just as an available one can.